**Projects in Claude**

Projects in Claude are self-contained environments. Each project has its own chat histories, its own knowledge base of uploaded material, and its own customized settings, including instructions for how Claude should respond. People use them to organize information, generate ideas and streamline their work process, whether the work is a professional task, a personal goal or a collaborative effort with a team. Every project can be customized to fit a specific need and workflow.